SSO and domain verification remain as configured when Anthropic retires an organization's Standard and Premium seats, and so do Compliance API access and keys. Admins keep their roles and permissions, feature and capability toggles hold their settings, and user accounts and sessions carry on. The company also keeps its existing org, with the same organization ID and UUID, since no new one is created by the Claude Enterprise seat migration.